**Q: My managedMcpServers entry for the bundled GitHub server keeps getting rejected. I set `server` and also a `transport`. What's wrong?**

The `transport` field is the problem. In Claude Desktop on third-party (3P) deployments, a built-in entry in `managedMcpServers` names the MCP server bundled with the app in a `server` field, which for GitHub takes the value `github`. That field replaces the `url`, `transport`, and `command` fields that remote and stdio entries use. An entry that mixes `server` with any remote or stdio field is rejected. Remove `transport` from your entry, along with any `url` or `command`, and let `server` alone identify the bundled server.